During a long agent task on the Claude API, users may be unable to tell what is happening, and the app may prefer to keep Claude's reasoning off the screen. A status line can fill that gap using the brief notes Claude writes between one tool call and the next, describing its findings and its next step. These notes are called progress updates.